An interactive Claude Code slash command may get back empty or invalid answers from AskUserQuestion, the tool it uses to prompt the user with options. The advised response is to check what was received first. On bad answers, the command says "Something went wrong gathering responses.", invites the user to try again or provide configuration manually, shows an alternative approach, and exits. On good answers, it carries on with normal processing. This is the Error Handling practice in `interactive-commands.md`, part of the plugin-dev plugin's command-development skill in anthropics/claude-plugins-official.